**Q: Our gateway exposes Claude under an alias that we made up, so Claude Desktop can't tell which model it really is. Can I tell it?**

Use `behavesAs`. Claude Desktop v4.29.0 (2026-10-27) added it to entries of the managed `inferenceModels` key. It names the Claude model behind a Model ID that Claude Desktop cannot identify, and a gateway alias like yours is the typical case. Once it is set, that Model ID gets the named model's effort levels and limits.

Check one side effect before rolling it out. As soon as any entry in `inferenceModels` sets `behavesAs`, sessions that Claude Desktop starts no longer read a person's own `modelPicker` setting from Claude Code's settings. A single entry with `behavesAs` is enough to trigger this.